**Q: I assumed that the Anthropic SDK uses a federated access token until its final second if renewal keeps failing. Is that how it behaves?**

It stops earlier. Under Workload Identity Federation, the SDK obtains a short-lived Claude API access token by exchanging a JWT from your identity provider. Thirty seconds before that token expires, the SDK performs a mandatory refresh. If this exchange fails, you get an error, since a token so close to expiry isn't safe to keep sending.

For a token that expires at 12:00:00, the mandatory refresh falls at 11:59:30. The earlier advisory refresh, at expiry minus 120 seconds (11:58:00), is the forgiving one: if the token endpoint is unreachable then, the SDK continues with the cached token.